**Avoiding trouble with large video frames in the Zoom Video SDK for Windows**

Large video frames can cause issues when raw data memory is in stack mode. For that reason the Zoom plugin's video-sdk/windows skill tells developers of Zoom Video SDK for Windows applications to use heap mode every time, for video, share and audio raw data alike. Each has its own field in the initialization parameters, and all three take the value `ZoomVideoSDKRawDataMemoryModeHeap`.

```cpp
ZoomVideoSDKInitParams init_params;
init_params.videoRawDataMemoryMode = ZoomVideoSDKRawDataMemoryModeHeap;
init_params.shareRawDataMemoryMode = ZoomVideoSDKRawDataMemoryModeHeap;
init_params.audioRawDataMemoryMode = ZoomVideoSDKRawDataMemoryModeHeap;
```